Wrong routing, failed tools, empty values and unexpected answers are four symptoms of broken behavior in Voiceflow that Claude's Voiceflow plugin has a skill for. To find the cause of such a problem, the skill works from the configuration, the traces and the transcripts. The plugin's page in the claude.com marketplace lists it under the name voiceflow-debug.